A grocery wholesaler's operations lead tightens the allowed discount on Tuesday, while a large promotion proposed on Monday is still waiting. She asks whether the old proposal can slip through under the old limit. In the merchant agent from anthropics/commerce-agents, limits are checked twice. `check_guardrails` in `merchant_agent/changes.py` runs when a change is staged (in `ChangeLedger.stage`, or the backend's equivalent), and it runs again in `check_apply_change` in `merchant_agent/gates.py` under the config in force at apply time. Monday's promotion is thus measured against Tuesday's limit.

The limits live in `merchant_agent/config.py`:

- `max_items_per_change`
- `max_price_delta_pct`
- `max_promotion_discount_pct`
- `max_restock_quantity`
- `max_campaign_budget`
- `max_listing_field_chars`

Her setting is `max_promotion_discount_pct`. The defaults for all six are demonstration values, so her team should choose numbers that suit the business.